Measuring how high quality can go is a different task from finding the cheapest Claude configuration that passes an eval. A cost-focused walk across model tiers and effort levels avoids the expensive corner, so the ceiling stays unknown unless a run is set aside for it. In the measured ordinary-workload migration, the program's frontier-tier run contributed nothing to locating the cost winner, yet it fits this second purpose. Within the model × effort walk, that run counts as the declared quality probe.